# Worked example: counting WebSearch calls in a Claude Code research fan-out

A developer opens an interactive Claude Code terminal session with default settings and asks for a survey of database drivers. The session's limit is 200 calls to the WebSearch tool. For simplicity, the arithmetic ignores any hourly refill.

1. The main conversation makes 20 WebSearch calls, which leaves 180.
2. The work fans out to six parallel subagents, each with its own context window, and each makes 30 calls. Subagents don't get separate allowances, so those 180 calls come out of the same limit and the total reaches 200.
3. Further searches appear in the conversation as calls that did nothing. Claude Code instructs Claude to proceed with the information already collected and to state that in its answer.
4. The developer runs `/clear`. With nothing left running, the count resets. Had a workflow, or other work that can still spawn subagents, survived the clear, the count would have carried over.

The limit is expressed in WebSearch calls, and each call may issue up to eight backend searches.

Running the survey with `claude -p` or through the Agent SDK changes the accounting. There the limit covers one turn, measured from the message sent until Claude finishes responding. The next message, or a new `claude -p` run, starts with a reset limit, including runs that use `--continue` or `--resume`. A turn that needs more can raise `CLAUDE_CODE_MAX_WEB_SEARCHES_PER_SESSION` or set `CLAUDE_CODE_WEB_SEARCH_REFILLS_PER_HOUR`.